The **Cloud environments** page in claude.ai admin settings, at claude.ai/admin-settings/cloud-environments, is where a Claude Code self-hosted environment is created by hand. Under **Self-hosted environments**, select **New**, give the environment a name, and select **Create**. The **New** button doesn't appear until an Owner has turned on **Allow self-hosted environments** on the same page. Self-hosted environments, which run Claude Code cloud sessions on your organization's own infrastructure, are in public beta on Team and Enterprise plans.